# Questions and answers: what the `sources` blocks of a Claude Tag Slack channel contain

These questions concern `anthropic_beta_claude_tag_slack_channel`, the resource in the Anthropic Terraform provider (public beta) for a Slack channel set up for Claude Tag, and specifically the blocks nested in its `sources` attribute.

**Where is the parent channel's identifier?**
Look in `slack_parent_channel`. Under `sources.guest_policy`, `sources.instructions` or `sources.model`, that block has a read-only string, `slack_channel_id`, that identifies the parent channel. The value starts with `slch_`.

**Which block gives the workspace's identifier, and what does the value look like?**
The `slack_workspace` block gives it, through a read-only string named `slack_workspace_id` whose value starts with `slws_`. The block has this form under `sources.guest_policy`, `sources.instructions` and `sources.model` alike, for example:

```text
sources.guest_policy.slack_workspace.slack_workspace_id
sources.guest_policy.slack_parent_channel.slack_channel_id
```

**Why does `slack_grid_channel` go one level deeper than those two blocks?**
Under `sources.instructions` and `sources.model`, what `slack_grid_channel` contains is a nested attribute where the other two blocks contain a string. That read-only attribute is called `slack`, and it carries Slack's own identifiers for the channel under another workspace.

**What is inside `default` and `slack_default`?**
For `sources.instructions` and `sources.model`, the provider's documentation lists no nested attributes in either block. `sources.instructions.default`, `sources.instructions.slack_default`, `sources.model.default` and `sources.model.slack_default` each have a schema heading with no attribute documented beneath it, in contrast to `slack_parent_channel` and `slack_workspace`, which each document one identifier string.